An `x-should-retry` header on a Claude API response overrides the status-based retry rule in the Anthropic Go SDK. With the value `true` or `false` present, the SDK does what the header says rather than what the HTTP status would suggest. This applies to most methods, including `client.Messages.New()`. Some create methods, such as `client.Beta.Agents.New()`, follow narrower rules: they retry only on a 429 or a failure to connect, even if `x-should-retry: true` appears on another error.